Omar is writing a test fixture for a tool that prints each Claude Workspace's settings. His flat mock data broke when real replies contained nested objects, so he needs a realistic shape to test against.

The Claude API's List Workspaces endpoint (`GET /v1/organizations/workspaces`, in the beta organization API) has a sample response in which a Workspace carries these two nested objects:

```json
{
  "data_residency": {
    "allowed_inference_geos": "unrestricted",
    "default_inference_geo": "global",
    "workspace_geo": "us"
  },
  "inference_data_privacy": {
    "human_review": { "type": "disabled" },
    "safeguards_storage": { "type": "internal" },
    "transcripts_storage": { "type": "internal" }
  }
}
```

In this sample, `data_residency` holds three plain strings. The entries in `inference_data_privacy` go one level deeper: `human_review`, `safeguards_storage` and `transcripts_storage` are each an object with a `type`. These are example values for one Workspace, so Omar's tool reads the real values from each item in `data`.